**Must a memory handler match the strings exactly?**

No. A header or error message that departs from Anthropic's suggested phrasing is allowed, because Claude works from the text it receives. What a handler cannot do is leave a command unimplemented. So the obligation is coverage of all commands of the Claude API memory tool (`memory_20250818`), while the specified behaviors and strings are the recommended content for the `tool_result` block that your application sends back.